**Avoiding anchoring when a bug's cause is unknown**

A single agent chasing an unclear bug tends to find one plausible explanation and stop looking. Once it has explored a theory, later investigation is biased toward it, which is called anchoring. In Claude Code, you can instead ask for 5 teammates that each pursue a different hypothesis, try to disprove one another's theories as in a scientific debate, and record the consensus in a findings doc. Whichever theory withstands the challenges is far likelier to be the real cause. This is debugging with competing hypotheses, done with an agent team, an experimental feature enabled by `CLAUDE_CODE_EXPERIMENTAL_AGENT_TEAMS=1`.